# On-call runbook: 4xx spike on requests that carry `thread`

**Scope.** Services that call the Claude Messages API with Message Threads (beta, header `message-threads-2026-08-12`). A create request starts a server-held conversation, and continue requests extend it by naming `previous_message_id`.

**Step 1: gauge the impact.** The five thread error codes are returned before the model runs. A failed request consumes no tokens and does not alter the thread.

**Step 2: group log lines by `error.details.error_code`.** Expect one code with status 404, `thread_not_found`, and four with status 400: `thread_fingerprint_mismatch`, `thread_already_continued`, `thread_continue_in_flight` and `thread_unsupported_request`.

**Step 3: look at the group with no code.** Some thread 400s have no `error_code` at all. Two known cases are a continue request that lacks `previous_message_id` and a continue request that includes `system` or `tools`, even set to `null`. Inspect the request builder for either mistake.

**Step 4: if `thread_fingerprint_mismatch` dominates,** check whether a deploy changed a field that must stay fixed across a thread. On the Claude API, for example, `fallbacks` must be sent on every request of a thread or on none; adding or dropping it midway triggers this error, although its value may change. Either restore the fixed fields so they match from request to request, or start new threads with the new settings.

**Step 5: if `thread_unsupported_request` dominates,** read `error.details.unsupported`. When that field is present, it names the offending feature. You can take the feature out of the request, or keep the feature and send the request without `thread`. One trigger is a fifth `cache_control` breakpoint, since a threaded request allows at most 4.